Two builds of a library's book-recommendation bot behave differently. The build on Claude Haiku 5.5 reasons after each catalog search, while the older build on Claude Haiku 4.5 thinks only at the start of its turn. Both call the Messages API.

Reasoning between tool calls is called interleaved thinking. For Claude Haiku 5.5 it comes with adaptive thinking and is on by default. Claude Haiku 4.5 and Claude Opus 4.5 are the exceptions: they interleave only when a request uses extended thinking together with a beta.

To get it in the older build, the developer uses extended thinking and sends this beta header on the Messages API:

```text
interleaved-thinking-2025-05-14
```

Extended thinking is deprecated, which is worth weighing before more work goes into the Claude Haiku 4.5 build.